**Skills as a source of domain knowledge in Claude Code**

A skill can give Claude domain knowledge in Claude Code so that it doesn't have to explore. For example, a "codebase-overview" skill could describe a project's architecture, key directories, and naming conventions. When Claude invokes the skill, it gets this context immediately instead of spending tokens reading multiple files to understand the structure.